**Upgrading tonight. Does file copying add a step?**

*We enabled file copying on our Kubernetes deployment of self-hosted Claude Managed Agents last release. I figured I'd leave the helper container's image alone since we never changed it.*

It does add a step. The helper is `cma-filesync`, the container that copies files in and out of each sandbox pod, and its image has to be built again from the new archive at each upgrade. Sandbox pods can't start without it. From the new archive's top directory, with `$REGISTRY`, `$TAG` and `$PLATFORM` set as for your other images, run:

```bash
docker buildx build --platform "$PLATFORM" -f kubernetes/filesync/Dockerfile -t "$REGISTRY/cma-filesync:$TAG" --push .
```

Copying is part of the Files API, which is in preview on self-hosted servers.